**Design note: keeping rollback workable when moving self-hosted Claude Managed Agents to 0.20.0**

Several upgrade tasks for 0.20.0 are shaped by the chance that you will return to the old release. Three areas need a plan.

*The pooler.* Where servers use PgBouncer in transaction mode (Azure's built-in PgBouncer counts), the two releases want different things. Release 0.20.0 needs version 1.26 or later, or agents' sessions can end for good, whereas the old release can stall behind those versions. Leave transaction mode ahead of the upgrade and go back to it, on 1.26 or later, only after committing to 0.20.0.

*The direct connection.* If you leave transaction mode by aiming the servers' connection string at the database itself (`database.url` on Kubernetes), edit the old and the new release's files alike. A rollback then bypasses the pooler too. Apply the edit only to the release running at that moment.

*The policy engine.* Deployments whose own authorization service replaces the built-in roles must hold two vocabularies at once. Because 0.20.0 renames and splits actions, and denying an old name leaves the new name undenied, add the new names before upgrading servers. Retain the old ones while rollback remains possible, since the old release uses them. Searching the new archive's documentation for `authorizer@v1` finds the table of names.

The authorizer setting itself can't be shared. Write `auth.server/authorizer@v2` in the new release's settings (`server.config` on Kubernetes) and leave `auth.server/authorizer@v1` in the old. Any check of the `X-Cma-Extension-Interface` header, in the service or its proxy, should pass both versions.